**Q: Is there a set sequence to what `/wrap-up` produces, or does Claude improvise it each time?**

The order is fixed. The `wrap-up` skill in anthropics/launch-your-agent, which closes out a Claude Managed Agent build, tells Claude to produce six parts in sequence:

1. A congratulation of one or two sentences, naming the agent and what it now does on its own.
2. The refreshed overview page, `agent-overview.html`, opened in the founder's browser.
3. "Here's what you built": a recap table of primitives, followed by the run log.
4. "Here's what's next", with suggested extensions.
5. A hygiene sweep.
6. One short closing line.

The skill treats the overview page as the closing artifact, and the chat just points at it.